The keys were rotated on Tuesday, yet a car-rental damage-report summarizer keeps calling Claude as the old identity. Its developer confirms that the container's environment holds the new values, then finds that a teammate once passed a set of AWS keys straight into the client's constructor while debugging.

Those hard-coded keys win. A client for Claude Platform on AWS (Anthropic-operated access with AWS authentication), such as the C# `AnthropicAwsClient`, resolves credentials in a fixed order. Explicit constructor arguments rank above every other source. The environment variables `AWS_ACCESS_KEY_ID`, `AWS_SECRET_ACCESS_KEY` and `AWS_SESSION_TOKEN` come second, ahead of the shared profile and then an assumed role or instance metadata. To make the rotated environment keys take effect, she removes the credential arguments and constructs the client as `new AnthropicAwsClient()`, keeping `AWS_REGION` and `ANTHROPIC_AWS_WORKSPACE_ID` set because both are required.